Priya, a research analyst, opens Claude one morning and finds a slide-formatting workflow already active that she never added. She rarely makes slides and wonders whether she is stuck with it.

She isn't. What she sees is an owner-provisioned skill, a packaged workflow that an owner of her Claude Team or Enterprise organization added for everybody. Owner-provisioned skills are enabled by default for everyone, which explains why it was on without any action from her. Users can toggle individual skills off if they choose.

Provisioned skills are listed under Customize > Skills, and Priya can switch off the slide skill while leaving the others enabled. For owners, the arrangement means approved workflows arrive turned on and consistent across the organization, while each person can still tailor their own experience.